**`claude_code_team_onboarding_guide_updated`**

The `claude_code_team_onboarding_guide_updated` activity in the Claude Compliance API feed (`GET /v1/compliance/activities`) records that a Claude Code team onboarding guide was created, updated or deleted. Its required `action` field holds the state change applied to the guide and takes one of four values: `"created"`, `"updated"`, `"deleted"` or `"unspecified"`. The object also has the required fields `actor` and `guide_short_code`.